**Q: So I've been building interfaces with AI help for a while, and honestly they tend to come out looking bland and samey. Is there anything official for Claude Code aimed at that?**

There is: the official frontend-design plugin provides a skill of the same name, **frontend-design**, which is best for creating polished UI components. The skills reference of the claude-automation-recommender skill, part of the claude-code-setup plugin in anthropics/claude-plugins-official, describes its value this way: "Creates distinctive, high-quality UI instead of generic AI aesthetics."

The same reference recommends frontend-design when a codebase uses React, Vue or Angular. A skill in Claude Code is packaged expertise, and skills from official plugins are added by installing the plugin with `/plugin install`.